**Handover note: the Claude Enterprise reporting scripts you are inheriting**

Three scheduled scripts feed our internal dashboard. Each is touched by a December 2026 Claude Platform change.

**The spend report still has an old product filter.** It selects `chat` and `cowork`. As of December 18, 2026, some Claude Science plugin use in Claude Enterprise organizations was counted under `science` rather than `chat`, `cowork`, or `chat_cowork_unified`. The change covered the Usage and Cost Analytics API and the usage and cost reports of the Claude Enterprise Analytics API. Please add `science` to the filter. Earlier usage stayed where it was, and `science` also includes the Claude Science app, so expect that app's usage in the results.

**The plugin inventory reports the wrong version at times.** It calls the Plugins API and labels the newest version of each plugin as the one being served to members. Anthropic announced on December 18, 2026, that Git-synced updates to organization-owned plugins can wait for their content scan, and that members keep their current version in the meantime. The rollout is gradual across organizations, so fix the script even if its output looks right today.

**The training tracker is unfinished.** Its purpose is to list Claude Academy progress. On December 21, 2026, the Admin API added a way for Claude Enterprise organizations to read which members took which Claude Academy courses and who finished them. You will need an Enterprise Admin API key that holds the `read:academy` scope. The endpoint is unavailable to any organization that has HIPAA readiness enabled.